The Plugins API, which inventories and manages an organization's plugins, is restricted to organizations on a Claude Enterprise plan. Claude Platform organizations, meaning those on Claude Console, cannot use it. Organizations that have HIPAA readiness enabled are excluded as well. Before building an integration against it, a developer should confirm that the organization is on Claude Enterprise and that HIPAA readiness is not turned on.